The organization behind a fitness-class scheduling app already has a legacy zero data retention (Legacy ZDR) arrangement. A developer evaluating Claude Opus 5.6 on the Claude API gets a 400 error stating that the organization or workspace "must have data retention enabled." The team would like to leave its current setup unchanged.

Some Claude models require 30-day data retention, and this error means the arrangement doesn't cover the model called. Three routes keep zero data retention:

* Use Enterprise Frontier Safeguards, provided the organization qualifies for it.
* For Claude Opus 5.6, check whether the organization can become eligible under Legacy ZDR.
* Call a model that doesn't require data retention, such as Claude Opus 5.5.

The first two depend on qualification or eligibility. The developer can run the app on Claude Opus 5.5 while checking on the others.